# A Conversation About a Research Agent's Web Access

Priya and Tom are configuring a research agent on Claude Managed Agents, which is in beta.

**Tom:** I set the cloud environment's networking to `limited`. That only covers sandbox commands, right? The web tools don't run there.

**Priya:** You're right about the location. `web_search` and `web_fetch` run on Anthropic's servers, as do the agent loop and the session history. Our custom tools run in our own application. The conclusion doesn't follow, though. In a `limited` cloud environment, the allowed hosts restrict both web tools as well.

**Tom:** So a host on the environment's list is enough for a fetch?

**Priya:** No. Each web tool has a domain list of its own, and our organization's web search and web fetch settings in the Claude Console limit them too. `web_fetch` has one more rule: it only opens a URL that has already shown up in the session.

**Tom:** That is several layers for a tool that reads pages. What does limited networking protect us from?

**Priya:** Two risks. One is data escaping through an open network, for example a `bash` command that posts a file to an outside host. Limited networking handles that alongside the `web_fetch` domain list. The other is sandbox code misusing a credential. There it works with credentials stored in vaults and approvals for risky actions.

**Tom:** Then for every site the agent should fetch from, I check the environment's hosts, the tool's domain list, and the Console settings.

**Priya:** Yes, and make sure the URL itself appears in the session before the agent needs it.